**Measuring the wait a person perceives in a streamed Claude reply**

Someone watching a streamed Claude API reply may see thinking text before the answer, so one start time is not enough to describe the wait. The Claude Cookbook's latency notebook takes the smallest recorded time as the moment anything appears, tracks the answer's start separately, and substitutes the finish time if the reply held no answer text. It labels these "first thing on screen" and "first answer text", and calls the finish "done", meaning time to last token (TTLT). In Python, `marks` maps `"thinking"`, `"text"` and `"done"` to elapsed seconds.

```python
first_on_screen = min(marks.values())
first_answer = marks.get("text", marks["done"])
ttlt = marks["done"]
```